A finished website from one plain-language request, with no long series of refinements, is the aim of a small Indian software company featured in an Anthropic case study. Its tool takes a single natural language prompt and returns a website or web application with multiple pages, forms that work, navigation and design choices already made. The company is Rocket (Rocket.new), and it builds on the Claude Platform.